A mobile game studio asks its coding agent to fix one crash and gets back a diff with new helpers, cleaned-up neighboring code, and a feature flag. The agent runs Claude Fable 5 at higher effort, the setting that trades intelligence against latency and cost. A scope instruction in the prompt prevents this unrequested tidying and refactoring:

```text
Don't add features, refactor, or introduce abstractions beyond what the task requires. A bug fix doesn't need surrounding cleanup and a one-shot operation usually doesn't need a helper. Don't design for hypothetical future requirements: do the simplest thing that works well. Avoid premature abstraction and half-finished implementations. Don't add error handling, fallbacks, or validation for scenarios that cannot happen. Trust internal code and framework guarantees. Only validate at system boundaries (user input, external APIs). Don't use feature flags or backwards-compatibility shims when you can just change the code.
```

Besides refactoring, the text rules out handling impossible errors, confines validation to user input and external APIs, and tells Claude Fable 5 to change code directly where a flag or compatibility shim is avoidable.